Marta runs operations at an architecture firm whose staff use Claude Desktop on a Team plan. Drafters keep adding extensions on their own, and she wants one place to decide which ones the firm uses.

The desktop extension allowlist does this job. It is a list of approved extensions that an organization uses to manage its members' access to desktop extensions in Claude Desktop. Owners and Primary Owners of Team and Enterprise plans can use it, so Marta needs one of those two roles in her organization. As an Owner, she opens Claude Desktop, goes to Organization settings > Connectors, switches to the "Desktop" tab and toggles Allowlist on. She then adds the extensions that her drafters need.